Besides querying data, the ClickHouse Claude Code plugin covers three tasks for ClickHouse Cloud users. They can monitor service backups, review billing costs and inspect ClickPipe configurations. The plugin's listing in the Claude plugin marketplace says each of these is done through natural conversation with Claude, the same way users browse their databases and table schemas.